Three agents at a regional radio network handle playlists, ad slots, and show notes, all on self-hosted Claude Managed Agents. They call MCP servers that sit behind the network's authorization server, and a developer currently supplies the token that gets them in. She would prefer each agent to have its own.

Workload authorization grants provide that. They were added in beta to self-hosted Claude Managed Agents on December 9, 2026, as part of agent identity. Your server can get an OAuth access token for each agent, in place of a token that you supply. The agents can then call MCP servers that an authorization server protects.

For the radio network, the playlist agent, the ad agent, and the show notes agent each get a token through the self-hosted server, and the hand-supplied token is no longer needed for those calls.